**How the Litigation Legal practice profile gets written**

A defense-side firm associate, a solo plaintiff's lawyer and an in-house counsel handling both sides each follow a different path through the opening interview of the Litigation Legal plugin, because it splits on role and side. Along the way Claude records house style, landscape and risk calibration, and produces a practice profile from them. The Claude Cowork skill that does this is `/cold-start-interview`.